An agency builds scheduling agents for several clients. One client uses Anthropic's API directly, two buy through AWS, and another works on Google Cloud. The lead engineer wants to know whether the approval rules for tool calls can be offered to all of them.

They can, through permission policies in Claude Managed Agents, which decide whether a tool call runs freely, waits for approval, or is judged by the server. The feature is in beta for all models on four platforms: the Claude API, Claude Platform on AWS, Claude Models on Google Cloud (Anthropic managed), and Amazon Bedrock.

Bedrock has a difference to plan for. There, an agent toolset or MCP toolset sent without a policy receives `auto`, or `always_ask` where `auto` isn't available. The agency can set policies in each agent's `tools` configuration when creating it, so the chosen rule is stated explicitly.